# Social Ads by OG: What the Plugin Is

"Social Ads by OG: TikTok, LinkedIn, Meta, Snapchat, Pinterest & Reddit Ads" is a plugin listed in the Claude marketplace. It lets a user create, manage and report on advertising for six social platforms from inside Claude: TikTok Ads, LinkedIn Ads, Meta Ads, Snapchat Ads, Pinterest Ads and Reddit Ads. Meta Ads here means Facebook Ads and Instagram ads. The work takes place on the user's live ad accounts.

**Scope.** The marketplace listing names five areas that the plugin handles: campaigns, budgets, rejected ads, pixels, and paid social reports across platforms.

**Structure.** Six components come with the plugin, one for each ad platform, and the listing describes every one of them as working "with Opus Growth":

| Component | Platform |
|---|---|
| `linkedin-ads` | LinkedIn Ads |
| `meta-ads` | Meta Ads (Facebook and Instagram) |
| `pinterest-ads` | Pinterest Ads |
| `reddit-ads` | Reddit Ads |
| `snapchat-ads` | Snapchat Ads |
| `tiktok-ads` | TikTok Ads |

**Behavior on live accounts.** Two rules in the listing describe what happens when something is created or altered. The first concerns new campaigns, which start paused; LinkedIn is the exception in form, since new campaigns there start as drafts. The second concerns changes to an account, which show a preview first. A campaign newly created through `meta-ads` or `tiktok-ads` therefore begins in a paused state, and one created through `linkedin-ads` begins as a draft.